# Why a saved conversation needs its thinking setting saved too

You corrected the code that altered earlier content, yet a conversation stored before the fix still carries that alteration. On a preserved-thinking model such as `claude-fable-5-1`, its history is what produced the Claude API's 400 "bound to a different conversation" error, and the history hasn't changed. The option that has the API drop invalid thinking blocks lasts for one request only, since nothing is kept between calls. Persist it with the conversation and send it on each subsequent request: `thinking.block_binding.prefix_mismatch_behavior` set to `"drop_block"`, together with the header `anthropic-beta: thinking-binding-controls-2026-08-01`.